**Writing a system prompt as ordinary Markdown**

Prose needs no YAML quoting when a Managed Agents system prompt is the body of a Markdown file. Settings such as name, model and tools sit above it as YAML frontmatter, between the `---` lines. This `claude-sonnet-5-6` agent has web fetch and web search disabled:

```markdown
---
name: Summarizer
model: claude-sonnet-5-6
tools:
  - type: agent_toolset_20260401
    default_config: {permission_policy: {type: auto}}
    configs:
      - {name: web_fetch, enabled: false}
      - {name: web_search, enabled: false}
---

You are a helpful assistant that writes concise summaries.
```

Saved as `agents/summarizer.md`, it is an agent file for `ant apply` in Anthropic's `ant` CLI, version 2.18.0 or later.